**`claude-opus-4-8` as the model ID being replaced**

`claude-opus-4-8` is the ID to swap out when Messages API code on Claude Opus 4.8 moves to Claude Fable 5.2. In Python:

```python
model = "claude-opus-4-8"  # Before
model = "claude-fable-5-2"  # After
```

The swap is one step in a two-layer migration. First come the changes specific to Claude Opus 4.8, and then every step of the Claude Opus 5 to Claude Fable 5.2 migration. If the layers conflict, follow the Claude Opus 4.8 guidance. Claude Opus models older than Claude Opus 4.8 require additional steps beyond both layers.